A security operations analyst watches endpoint sensors across a company's fleet. Claude Desktop on third-party (3P) has its own virtual machine, and the analyst wants to see what that virtual machine says about installing the company's endpoint detection and response (EDR) sensor. So far he has been messaging individual users to ask what they see.

EDR install events cover this. They contain what Claude's virtual machine reports about an EDR sensor's install, and they are part of the OpenTelemetry export that Claude Desktop on 3P sends to the organization's own collector. The export is off until the organization sets it up, so the analyst asks the desktop team to configure it and then reads the events in the company's collector. This export is independent of the telemetry that the app sends to Anthropic.